**Starting Claude Code work by clock, API call or GitHub event**

Once an hour is the fastest that a recurring schedule can fire for Claude Code jobs hosted on Anthropic's infrastructure; anything more frequent is outside what this option does. Time is only one way to start such a job, though. Your code can send an HTTP POST to the job's API endpoint, a GitHub event like an incoming pull request can set it off, or a cron schedule can run it daily at 9am. All of these are triggers for the cloud scheduled task, a research-preview feature of Claude Code previously known as routines.